**Tool reference: the Lacuna Research connector**

Lacuna Research, a Claude marketplace connector for machine learning and AI literature, lists 13 tools. One name begins with `search_` and the other twelve begin with `get_`. Grouped by the subject in each name, they are:

| Subject in the name | Tools |
|---|---|
| Search | `search_lacuna` |
| Paper | `get_paper` |
| Resource | `get_resource` |
| Hypothesis | `get_hypothesis` |
| Direction | `get_direction`, `get_direction_papers` |
| Author | `get_author_context`, `get_author_directions`, `get_author_neighbors`, `get_author_papers` |
| Institution | `get_institution_authors`, `get_institution_context` |
| Venue | `get_venue_context` |

Authors form the largest group, with four tools. Directions and institutions have two each.

No account is needed to use any of the 13, and each one is read-only.

Among the tasks that the connector supports, two concern people and fields more than single papers. The first is finding researchers. Claude can identify those who work on a topic, those at an institution, or those who publish at a venue. The second is mapping a research area. A map covers the area's main lines of work, its leading authors, and research hypotheses, which the marketplace listing describes as generated.